A gardening app has two screens that call Claude. One is an open-ended chat about a user's backyard that can run for many turns. The other sends a fixed planting calendar followed by a one-off question. Both resend the same text again and again.

Prompt caching in the Messages API addresses this by reusing an already-processed prompt prefix, and it can be switched on in two ways.

The chat screen suits automatic caching. One `cache_control` field at the top level of the request places the cache breakpoint, the point where the cached prefix ends, on the last cacheable block and moves it forward as the history grows.

The calendar screen suits explicit cache breakpoints. Here `cache_control` goes directly on an individual content block, such as the one holding the calendar, which gives the developer fine-grained control over exactly what gets cached.